`memories.update` locates its target by `mem_...` ID, not by path. On a Claude Managed Agents memory store (public beta), it mutates an existing memory, which is one text file, and can change the `content`, the `path`, or both. The Python SDK signature is `memories.update(mem_id, memory_store_id=..., path=..., content=...)`. This call changes only the text of `mem`, a memory that was created or retrieved earlier:

```python
client.beta.memory_stores.memories.update(
    mem.id,
    memory_store_id=store.id,
    content="Always use 2-space indentation.",
)
```